Dev renamed his TypeScript weather server halfway through a weekend project. Now his attempt to list it with `mcp-publisher publish` ends in "Registry validation failed for package", even though the package is on npm.

The MCP Registry, the preview-stage metadata catalog for Model Context Protocol (MCP) servers, requires an ownership-verification marker in each package. For npm packages the marker is the `mcpName` property in `package.json`, and it must match the `name` property in `server.json`.

In `package.json`:

```json
{ "mcpName": "io.github.my-username/weather" }
```

In `server.json`:

```json
{ "name": "io.github.my-username/weather" }
```

Both snippets show only the relevant property. Dev should confirm that `mcpName` exists and that the two values are the same; a rename applied to one file alone breaks the match. This marker is specific to npm, as PyPI and NuGet packages carry theirs in the README.